**OAuth tokens in the Claude Science desktop app**

OAuth tokens were the credentials that the Claude Science desktop app used to authenticate with Anthropic's servers. This authentication method is intended exclusively for purchasers of Claude Pro, Max, Team and Enterprise subscription plans. The support article "Logging in to your Claude account" at support.claude.com explains how users authenticate with OAuth tokens. The desktop app has closed, and Claude Science is now in Claude.